An incremental sync of Claude Academy course records needs one saved value between runs: the greatest `updated_at` among the enrollments already read from the Admin API. Plan for imprecision. Some returned records may be unchanged, records that dropped out go unreported, and a rejoined member, a changed email address or a changed course title might not surface. Claude Enterprise organizations (not those with HIPAA readiness enabled) with a `read:academy` key pass the saved value in Python as `updated_at_gte`:

```python
client = anthropic.Anthropic()
last_updated_at = "2026-10-08T18:04:10.250000Z"

for enrollment in client.organization.academy.enrollments.list(
    updated_at_gte=last_updated_at, order_by="updated_at", order="asc", limit=1000
):
    print(enrollment.id, enrollment.status.type)
```